A parks department planner named Devon keeps a sticky note of the places he has logged in to Claude for Government, because he worries about cutting off the window he is working in when he tidies up old logins.

The **Sessions** tab in the Claude for Government web portal makes the note largely unnecessary. A session is one active sign-in, and each gets its own row. The row tells Devon three things: which kind of application the sign-in is for, how it was established, and when it started. The sign-in he is using at that moment carries the label **this session**. By reading the application type and start time, and leaving the row marked **this session** alone, he can pick out the older sign-ins.